An events company's coordinator keeps separate chat threads for each conference and sets phone alarms to rerun a weekly summary. Her administrator wants to know which settings govern grouped work and recurring jobs in Claude Desktop on 3P (third-party).

Projects and scheduled tasks are managed with four keys in the Capabilities category. `projectsEnabled` is named "Allow projects" in the app, `managedProjects` is "Managed projects", and `projectCoordinatorEnabled` is "Project coordinator". Recurring work falls under `scheduledTasksEnabled`, shown as "Allow scheduled tasks". For this coordinator, `projectsEnabled` and `scheduledTasksEnabled` are the two to review first. Unless a key is labeled otherwise, the administrator can set it in an MDM profile or the local configuration file, or return it from a bootstrap server. Each of the four carries the Admin Console badge, so it also works with Admin Console deployments.